Live captions in a theatre's subtitle tool need quick replies, and when the act changes, the developer slips new instructions in by faking a user message. She is reviewing request options and wants to know whether any of them alters data handling.

Four Claude Messages API options are relevant. Fast mode (`speed: "fast"`) uses the same endpoint with faster inference, and zero data retention (ZDR) applies regardless of the speed setting. Mid-conversation system messages (`role: "system"`) replace the faked message; they flow through the standard inference path, and nothing is stored server-side after the response. The other two are effort (`effort`) and data residency (`inference_geo`).

On `/v1/messages`, all four are fully eligible for ZDR (Legacy and the beta EFS) and for HIPAA readiness. Under Legacy ZDR, a Covered Model (one that otherwise requires 30-day retention) is included only if the organization qualifies.